Firefox Control, the Claude marketplace extension for controlling Mozilla Firefox, is set up in a fixed order. The user starts by installing the separate Firefox add-on from https://addons.mozilla.org/en-US/firefox/addon/browser-control-mcp/. The add-on's settings page then opens automatically and shows a secret key. The user copies that key and pastes it into the configuration of the Firefox Control extension.